**Design note: keeping a Bundle's repository lists in version control**

The platform team wants one reviewed file to describe which GitHub repositories Claude can use from Slack. The file maps to a Claude Tag Bundle, which gives Claude access to repositories wherever the Bundle is attached in Slack. Each Bundle carries a write access list, `repositories`, and a read-only list, `read_only_repositories`.

*Interface.* The pipeline calls the Bundle repositories endpoints, which get and update a Bundle's repositories. They belong to the Claude Tag API, a beta (header `experimental-claude-tag-2026-10-21`) open to Claude Enterprise organizations only. The Enterprise Admin API key needs `read:claude_tag` for reads and `write:claude_tag` for updates.

*Ownership.* The file is one of two writers. No lock exists for these lists, and people keep the ability to edit them in claude.ai even when the organization limits manual changes. The design therefore can't assume that the live lists equal the last merged file.

*Conflicts.* Between an API update and a claude.ai edit, whichever comes later wins. If the pipeline runs at 09:00 and someone adds `acme/web` to the write access list in claude.ai at 10:00, the addition stands. If the pipeline then sends `repositories` at 11:00 without `acme/web`, the repository is removed, since an update replaces each list that it sends.

*Decision.* Every run begins with a fresh read and compares it to the file before updating. The read also supplies current names, which matters because a renamed repository's former name can grant access to another repository that took the name. An edit made in claude.ai after that read is still lost if the pipeline sends the same list without it.

*Record of changes.* A repository change on a Bundle records an event in the Claude Tag Activity Feed, so the team consults the feed alongside the file's history.